# Practice problems: operating self-hosted Claude Managed Agents on Kubernetes

In these problems, `cma-values.yaml` configures the sandbox pods that run agents' tools, and `egress.mode` sets what they can reach.

**Problem 1.** Agents clone from one Git host and need nothing else. A colleague proposes `gateway` with that host plus `api.anthropic.com`. What should change?

*Solution.* Remove `api.anthropic.com`. The sandboxes don't need it, and code with its own Developer API key can move data out through it. `gateway` fits, since it allows your servers, the dispatcher and only the listed hosts through the egress gateway. The Git host accepts uploads, so it can still receive data.

**Problem 2.** The sandboxes aren't installed yet. Should you begin on `publicInternet` and tighten later?

*Solution.* No. A change to or from `closed` or `gateway` stops existing sandboxes from working, and replacing them erases their `/workspace` files. Start with the gateway by swapping `upgrade` for `install` in the last `helm` command of the gateway's steps.

**Problem 3.** Give the DNS line for a GKE Autopilot cluster and for one with NodeLocal DNSCache.

*Solution.* Autopilot uses Cloud DNS for GKE: `gke: {dns: cloudDns}`. The other needs `gke: {dns: nodeLocalCache, kubeDnsUpstreamIP: <address>}`, using the clusterIP of `kube-dns-upstream` in `kube-system`.

**Problem 4.** Your load balancer bypasses the `cma-server` Service and targets server pods. Which path does it probe?

*Solution.* `/cma-server/readyz` on every pod, skipping those that return `503`. The Service would have done this filtering itself. `/cma-server/healthz` is for checking the TLS front end from outside and returns `{"status":"ok"}`.